An astronomy club's observing planner answers "when does the moon rise?" as well as requests for a full night's telescope schedule. Its volunteer developer has a Microsoft Foundry account and wants to try Claude Mythos 5.2 and Claude Fable 5.2 side by side, letting the model reserve deep reasoning for the schedules.

Adaptive thinking does this: Claude determines whether a request needs thinking and how long to spend. For these two families, the route on Foundry is the Messages API on Microsoft Foundry (hosted on Anthropic), which lists versions 5.2, 5.1, and 5 of both Claude Fable and Claude Mythos. Microsoft Foundry (hosted on Azure) lists neither family, only certain Opus, Sonnet, and Haiku models.

On the Anthropic-hosted option, the setting looks like this:

```json
{"thinking": {"type": "adaptive"}}
```